**Q: I'm writing a little script that walks through our telemetry destinations on the Claude API. What does the response look like at the top level, and how do I know when to stop looping?**

A response from List Telemetry Destinations (`GET /v1/organizations/telemetry_destinations`) has two top-level fields:

- `data` is an array of TelemetryDestination objects, holding the destinations on the current page with the newest first.
- `next_page` is either a string or null. A string is the cursor for the next page, which you send back as the `page` query parameter. Null means you have reached the last page.

So your script should collect `data` from each response, request again while `next_page` is a string, and stop once `next_page` is null.